**Checklist: porting an Anthropic SDK middleware to another language**

When a Claude integration is rewritten in a new language, its middleware (code that the Anthropic SDK runs around each HTTP request) keeps its logic and changes its syntax. Work through these checks.

**1. Keep the shape.** A middleware can be written as a function whose parameters include the outgoing request and the next handler. The next handler is the following middleware. When no middleware follows, the next handler sends the request with the HTTP client.

**2. Keep each statement on its side of the forwarding call.** Statements placed before the call to the next handler run on the way out, and statements placed after it run on the way back.

**3. Keep the return value.** The function returns the next handler's response, or a replacement for it.

**4. Translate the forwarding call and the registration.** Registration of several middleware happens when the client is created.

| Language | Forward the request | Register two middleware |
|---|---|---|
| C# | `next(request, cancellationToken)` | `Handlers = [first, second]` |
| Go | `next(req)` | `option.WithMiddleware(first, second)` |
| Java | `nextClient.execute(request, requestOptions)` | `.addInterceptor(first).addInterceptor(second)` |
| PHP | `$next($request)` | `'middleware' => [$first, $second]` |
| Python | `call_next(request)` | `middleware=[first, second]` |
| Ruby | `call_next.call(request)` | `middleware: [first, second]` |
| Rust | `next.run(request)` | `.middleware(first).middleware(second)` |
| TypeScript | `next(request)` | `middleware: [first, second]` |

A port from Go to Java, for instance, turns one `option.WithMiddleware` call into two chained `.addInterceptor` calls and adds `requestOptions` to the forwarding call.